A litigation associate spends much of her day in Claude and wonders whether the Thomson Reuters legal assistant that her firm licenses can be reached from there. It can, through the CoCounsel Legal connector. Thomson Reuters offers it in the Claude marketplace under the heading "Thomson Reuters CoCounsel Legal, in Claude," and its purpose is to bring CoCounsel Legal into Claude.

She can find the listing at https://claude.com/marketplace/plugins/cocounsel-legal-connector, where an "Add to Claude" link opens in a new tab. Before she uses it, she needs a CoCounsel Legal license, a Thomson Reuters Account, and to have switched to the next generation of CoCounsel. The connector is offered as a pilot, and its use is governed by her firm's agreement with Thomson Reuters for CoCounsel Legal and by the terms on the listing page.